**Checklist wanted: my approval app lost its connection while a Managed Agents session was waiting on tools.**

*What do I look at once I'm back?*

For a paused Claude Managed Agents (beta) session, work through three checks:

1. Find the most recent `session.status_idle` event and read `stop_reason.event_ids`, the list of calls to answer. With async tools, that list can be incomplete.
2. Before confirming a call that shows `ask`, search the session's events for your earlier `user.tool_confirmation`. Approval doesn't change `evaluated_permission`, so an approved call still reads `ask`.
3. Skip a call when its session thread has terminated, or when the thread already contains an `agent.tool_result` or `user.custom_tool_result` for it that you didn't send.